Hours recorded against a work order are sometimes just the routing standard under a work order number. For that reason `quote-build`, the quoting skill of the claude-for-manufacturing plugin, never places suspect actuals ahead of an estimate derived from geometry. The suspect rows are not removed from the consolidated dataset; they remain visible, and `confidence_reason` must spell out the work orders, the figures and the distance between them. The value that identifies these rows in `actuals_confidence` is `probable_standard`.